A knitting-pattern assistant on `claude-sonnet-5-5` treats any Claude API 400 that mentions thinking the same way: it resends with `thinking.block_binding.prefix_mismatch_behavior` set to `"drop_block"` and the beta header `thinking-binding-controls-2026-08-01`. Some failures come straight back.

That setting addresses the error whose message includes "The block is bound to a different conversation", raised when content before a thinking block changed. Other errors can look similar without that phrase, and the setting might not clear them:

- a message that stops right after "Invalid `signature` in `thinking` block"
- a message saying "cannot be modified"
- a message about `budget_tokens`
- a message about `temperature` or a prefilled reply

The first is easy to confuse, because the bound-conversation error opens with the same words and then continues. The developer should apply the fallback only when the exact phrase is present, and troubleshoot the other errors separately.